`/ship`, the Claude Code command that opens a pull request or merge request, doesn't always commit and push. In some cases it leaves that to you and says why. Its message can start with `Nothing committed or pushed`, `Nothing pushed`, `I didn't push anything`, `There is no pull request to watch`, or `This branch has no open pull request`. Read the reason, take the step that fits your case, and then run `/ship` again with the same arguments that you used the first time.